**Stopping Claude in one Slack channel so a re-invite doesn't revive it**

An Owner or Claude Tag admin can make Claude stay silent in a single Slack channel or workspace no matter who invites it again. People who mention `@Claude` afterward get a notice that it's disabled, although in a Slack Connect channel nothing is posted at all. The control is on the scope's own page, at the top of its **General** tab: turn off **Enable Claude Tag in this channel**, or **Enable Claude Tag in this workspace** for a whole workspace. Organizations with the single **Respond in channels** switch have that switch in place of these.